**Question:** Our company has negotiated rates, but I assumed `/cost` in Claude Code always reports list price. Is there any way to make it show what we really pay?

**Answer:** It does not have to use list price. Claude Code 2.1.243 added `modelPricing`, a managed setting that supplies an organization's contracted per-model rates and its discount multiplier. With it in place, those values are used instead of list price in three places: the `/cost` command, the status line, and the cost figures reported in telemetry. Note that `modelPricing` was added as a managed setting, so it belongs in your organization's managed settings.